**How to add a workspace to a telemetry destination with curl (Claude API)**

These steps use the Claude API's beta endpoint Add a Telemetry Destination Workspace, which places one workspace on the workspace list of a telemetry destination, the target that receives workspaces' spans.

1. Collect the two IDs. Both are string path parameters: `destination_id` identifies the destination and looks like `tdst_...`, while `workspace_id` identifies the workspace to add and looks like `wrkspc_...`. Put them in `DESTINATION_ID` and `WORKSPACE_ID`.

2. Send a POST with no body. Because the URL carries both IDs, the request sets `Content-Length: 0`:

```bash
curl https://api.anthropic.com/v1/organizations/telemetry_destinations/$DESTINATION_ID/workspaces/$WORKSPACE_ID \
    -X POST \
    -H 'Content-Length: 0' \
    -H 'anthropic-version: 2026-10-21' \
    -H "Authorization: Bearer $ANTHROPIC_API_KEY"
```

The endpoint defines two optional headers. `anthropic-version` is a string, set here to `2026-10-21`. `anthropic-beta` is an array of AnthropicBeta values, and this request leaves it out.

3. Read the response. A successful call returns a `BetaTelemetryDestinationWorkspace` object, which stands for a workspace on the destination's list. An example 200 body, with placeholder IDs, looks like this:

```json
{
  "created_at": "2019-12-27T18:11:19.117Z",
  "telemetry_destination_id": "telemetry_destination_id",
  "type": "telemetry_destination_workspace",
  "workspace_id": "workspace_id"
}
```

4. Repeat the call if you are unsure whether it went through. When the workspace is already on the list, nothing changes and the API hands back the entry that exists.